The configuration with no roster and no dynamic workflows is the right one for simple or single-step agents in Claude Managed Agents (beta). A roster is a list of agents to delegate to, and a dynamic workflow is a program that runs many agents in phases. An agent that answers one question at a time also goes without both, provided that answering involves no fan-out into separate pieces. On the `multiagent_20261001` type (unavailable on Amazon Bedrock), both features default to enabled on create, so turning them off means setting `subagents` and `workflows` to `{"type": "disabled"}`.